**Q: Once the Runway Dev MCP is hooked up to my account, what can my coding agent actually see or change?**

The Runway Dev MCP, part of the Runway Dev plugin in the Claude marketplace, connects to your Runway Dev account and gives the agent four abilities:

- It can inspect the models your project can use, including their input limits and prices.
- It can manage Model Router configurations and live-avatar resources.
- It can inspect recorded task-routing decisions.
- It can read the task error details that are available.

Three of these involve looking things up. The management ability covers changes, and the tool list reflects that with entries such as `update_model_router` and `delete_avatar`. For example, an agent writing integration code could check a model's input limits and price before you choose it.